An organization holding a Priority Tier commitment on the Claude API may want some Messages API calls to leave its prioritized capacity untouched. Without any setting, those calls draw on Priority Tier, because the default value `"auto"` uses that capacity when available. To keep a call on standard capacity alone, pass `"standard_only"` as the `service_tier` parameter, as this Python SDK example does:

```python
import anthropic

client = anthropic.Anthropic()

message = client.messages.create(
    model="claude-sonnet-4-6",
    max_tokens=1024,
    messages=[{"role": "user", "content": "Suggest three names for a bakery."}],
    service_tier="standard_only",
)
```

Priority Tier commitments can no longer be purchased, so this choice matters to existing holders.